A beta header is the opt-in mechanism on Claude Platform for functionality that has not yet joined the standard API. By including one, a developer gains access to experimental features and to new model capabilities. One example is `managed-agents-2026-04-01`, the header that Claude Managed Agents vaults require; vaults register an end user's third-party credentials for sessions to use and are in beta on every model.